Neither models nor classifiers are trained on the inputs and outputs covered by one of Anthropic's guarantees to business customers. That data serves only automated safety monitoring, which searches for patterns of misuse over many requests. Anthropic words the commitment as "We never train on your data," and it applies to customers using Enterprise Frontier Safeguards (EFS).